`tasks/list` retrieves a list of tasks in the Model Context Protocol (MCP) proposal SEP-1686, created on 2025-10-20. It is sent by a requestor, the party that attaches tasks to requests, and supports pagination through an optional `cursor` param:

```json
{
  "jsonrpc": "2.0",
  "id": 5,
  "method": "tasks/list",
  "params": {
    "cursor": "optional-cursor-value"
  }
}
```

The example response has a `tasks` array and a `nextCursor`. Its entries include `taskId`, `status` and `keepAlive`, and the entry with status `working` also has `pollFrequency`. SEP-1686 is a historical record of the experimental tasks feature in the `2025-11-25` specification.